REVIEW.md is a file that Claude Code's `/code-review` command has supported since version 2.1.333. From that release, a local review follows the REVIEW.md at the root of the repository, and the copy it follows is the one on the repository's default branch. The Claude Code changelog lists this as an addition in 2.1.333.

```
/code-review
```